**`person_actor` and agent operations on Amazon Bedrock**

`person_actor` callers, meaning those signed in through an identity provider, can be refused every agent operation in Claude Managed Agents on Amazon Bedrock (beta). Create agent and list agents are two examples. To start a session, such a caller needs the ID of an agent that has an `execution_identity`, the IAM role the session will run as. Only a caller that signs in as an IAM role can create that agent and hand over its ID.